**Q: A colleague swears she signed up for a Claude Academy course, yet her enrollment isn't in our API results. I thought the list showed everything our people ever enrolled in?**

It shows less than that. The Claude API's beta List Academy Enrollments endpoint (`GET /v1/organizations/academy/enrollments`) applies two conditions: the enrollment must belong to a current member, and it must count toward your organization. An enrollment, which is one member's progress in one Claude Academy course, usually counts toward whichever organization the member was signed in to at the moment of enrolling.

If your colleague was signed in to a different organization when she enrolled, that is a likely explanation. The endpoint works only for Claude Enterprise organizations without HIPAA readiness enabled, not for Claude Platform (Claude Console) organizations.